A low balance message can appear in Claude Code even while the Claude Console still shows unspent credits:

```text
Credit balance too low · Add funds: https://platform.claude.com/spending/billing
```

One cause is a balance made up entirely of the API credits bundled with a Claude Max, Ultra, or Team plan. Those credits can't pay for a Claude Code session, so Claude Code reports the balance as too low for that uncovered request.